`cannot_sign_out_membership_admin` is a sign-out error with HTTP status 403 in the beta organization Users API on the Claude platform. Two conditions define it: the member is a membership admin, and the person the API key or token belongs to is not allowed to sign out membership admins.

```
error_code: "cannot_sign_out_membership_admin"
```